Two situations on a linked organization's side produce the same 402 response from the Claude Messages API. In one, the organization linked to the request's user profile has hit a spend limit of its own choosing. In the other, it does not have enough credit for the request. A caller of `POST /v1/messages` cannot tell these apart from the response, because both arrive with `error.details.error_code` set to `linked_organization_spend_limit_reached`.